`list-orders` and `run-analytics-query` are the Shopify tools that the business-pulse skill in Anthropic's Small Business plugin uses when Shopify is connected. Together they supply orders, revenue and the sales trend, comparing this 7 days with the prior 7. The skill also filters `list-orders` to unfulfilled orders past their promise date and puts those orders on the watch list by name. With Square connected, fulfillment issues come from the Square orders API via `make_api_request` and get the same watch-list treatment.